`CLAUDE_CODE_DISABLE_ACCOUNT_DIALOG` set to `1` turns off the Claude Code dialog that reads "This session belongs to another account". It requires v2.1.337 or later, and Claude Code ignores it in project and local settings. Note what continuing such a session does: if it was started under another account or organization, your current account receives its history, including the contents of files Claude read.

```bash
export CLAUDE_CODE_DISABLE_ACCOUNT_DIALOG=1
claude
```